**Q: Our team already keeps a document of skill registries we follow and sources we've approved or blocked. Do I need to retype all that during legal-builder-hub setup?**

You don't. Before its five practice questions, the `cold-start-interview` skill in `legal-builder-hub` (anthropics/claude-for-legal) asks whether you already have a list of community-skill registries you watch, or an allowlist or blocklist of skill sources. You can paste the contents, share a file path, or say "no," in which case it adds the default. If you upload a file, the skill has Claude read it, extract the registry URLs and the allowlist/blocklist entries, and confirm what it found with you. It then writes `allowlist.yaml`, the file the skill installer checks before fetching anything, and summarizes the entries in your profile.